**`client.beta.sessions.resources.update` (Python SDK)**

`client.beta.sessions.resources.update` rotates the GitHub token of a repository mounted on a running Claude Managed Agents (beta) session. It takes the resource ID first, followed by `session_id` and the new `authorization_token`. The resource ID can be read from `client.beta.sessions.resources.list`; this example uses the first resource listed for an existing `session`.

```python
listed = client.beta.sessions.resources.list(session.id)
repo_resource_id = listed.data[0].id

client.beta.sessions.resources.update(
    repo_resource_id,
    session_id=session.id,
    authorization_token="ghp_your_new_github_token",
)
```